**Permission modes and the prompt cache in Claude Code**

The Manual and accept edits permission modes can be switched back and forth in Claude Code without losing the prompt cache, which lets the API reuse the already processed start of each request. Plan mode needs more care under the `opusplan` model setting: with that setting, entering or leaving plan mode can be a model switch, and a model switch triggers a slow uncached turn.